The merged Chat and Cowork home became the default for third-party (3P) deployments in Claude Desktop v1.26832.0, released on 2026-08-06. In it, the "New" button starts either a chat or a task from one composer. The sidebar shows Home, which lists chats and tasks together, and Code appears alongside it.